A QA tester named Marit keeps a text file open while testing an inventory lookup tool on an MCP server. After every call she pastes in what she sent and what came back, so she can trace which input failed.

The MCP Inspector web client already records this. In the Tools tab, a **History** panel below the form and result keeps each call she makes, up to 20 runs per tool, with its outcome, time and duration. Expanding a run reveals the arguments that were sent and the full result envelope.

The record lasts only as long as the session. Disconnecting from the server or switching to a different server clears the history, so anything Marit needs for a bug report should be copied out before she does either.